**Claude keeps filing duplicate tickets through our issue tracker Bundle. Can I tell it to check first, from a Python script?**

Yes. Update the Bundle's instructions with the Anthropic Python SDK, passing the Bundle's `capp_` ID:

```python
client = anthropic.Anthropic()

bundle = client.beta.organization.claude_tag.bundles.update(
    "capp_011CZkZjLP1cWxj5EtMmdgbq",
    instructions="Look for an open issue before you file one.",
)

print(bundle.instructions)
```

The call replaces the existing text, and what you send has to follow the rules for Bundle instructions. Sessions that start after the update receive the new wording, while those already running do not. Every Slack channel and workspace with the Bundle attached shares that wording. Your Enterprise Admin API key needs `write:claude_tag`, and the Claude Tag API is a beta limited to Claude Enterprise organizations.